**The history lists changes but no text**

Mei, a support lead, wants to read the earlier wording of a note that her help-desk agent keeps about refund steps. A developer pulls the history for her, and every entry shows `"content": null`.

This is the default behavior of Managed Agents memory store operations on Amazon Bedrock (beta). The `view` query parameter decides whether a `memory` or `memory_version` in the response includes its `content`. It defaults to `full` on retrieve operations and to `basic` on list, create and update operations. List Memory Versions is a list operation, so the text is left out unless the request asks for it:

```
GET /anthropic/v1/memory_stores/{memory_store_id}/memory_versions?view=full
```

With `full`, a list returns at most 20 items per page. Deleted and redacted versions still show `null` content.